The `caching` field decides whether the Claude API advisor tool (beta) caches the prompt of the advisor, the model that the executor model consults for planning. When it is set, every advisor call writes a cache entry at the chosen TTL (time to live), so later calls in the conversation read the stable prefix. When the field is omitted, the advisor's prompt is not cached.

```json
{
  "type": "advisor_20260301",
  "name": "advisor",
  "model": "claude-opus-5-6",
  "caching": {"type": "ephemeral", "ttl": "5m"}
}
```